**What does "tool_use ids were found without tool_result blocks immediately after" mean?**

Treat this Claude API error as a prompt to inspect how your tool results are formatted in the message history. Start with these rules:

- The `user` message with results comes directly after the `assistant` message containing the `tool_use` blocks, with no other message between them.
- Each `tool_use` block gets a `tool_result` block, including calls whose tool failed.
- Each result's `tool_use_id` equals the `id` of the call it answers.
- The `tool_result` blocks sit first in the content array, ahead of any text.

For async tools, which answer a call before the tool finishes, the adjacency rule covers just the first result block of each call.